**It's only a string, so why validate it?**

*Reviewer flagged my web-scraping tool as an injection risk once Claude calls it from code. It returns plain text. Overcautious?*

The reviewer has a point. In programmatic tool calling on the Claude API, Claude's code runs in a code execution container (`code_execution_20260120` or later) and receives your user-defined tool's results as strings. A string can hold any content, including code snippets or executable commands that the execution environment might process.

Your scraper returns data from external sources, which is one of the two cases that call for care. The other is a tool that accepts user input. In either case there is a code injection risk if the output gets interpreted or run as code, so validate the results before they are used.